`using Anthropic.Models.Messages.Batches;` is the import for Batch API types in the Anthropic C# SDK for the Claude API. The namespace extends the name `Anthropic.Models.Messages`, which holds the non-beta request and response types such as `MessageCreateParams` and `Model`, by one more segment. Code that refers to batch types and to ordinary message types lists a directive for each.

```csharp
using Anthropic.Models.Messages;          // non-beta request/response types
using Anthropic.Models.Messages.Batches;  // Batch API types
```